One repair that reaches all users is possible, Aaron Dignan says, because Rocket Money can pinpoint the particular classifier or individual call responsible for an error. Dignan is the company's VP of Product & AI, and the system he describes is Rowan, the Claude-based financial agent whose requests pass through a classifier and then to subagents that each do one thing.